**Tracing MCP problems after Claude Code 2.1.219**

When a `${VAR}` entry in a managed MCP allowlist or denylist is resolved, Claude Code 2.1.219 takes the value from the startup environment and managed-settings env instead of settings-file env. Stray whitespace hidden at the start or end of an MCP config value draws a warning in that version. For a server that will not connect, the HTTP status and the error text are reported in two places, the `/mcp` command and `claude mcp list`.